**How many types of Agent Skills does Claude have, and what's inside each?**

There are two. Pre-built Agent Skills come from Anthropic and cover common document tasks (PowerPoint, Excel, Word, PDF). Custom Skills are ones you create yourself to package domain expertise and organizational knowledge.

The makeup is the same for both kinds. Each Skill is a modular capability that packages instructions, metadata, and optional resources such as scripts and templates. They also work the same way at run time: when a Skill is available in your environment and relevant to the request, Claude uses it automatically, whether Anthropic wrote it or you did.